**Q: Where do I put per-request status text so prompt caching keeps working?**

Append it to the end of the newest user turn, after the last cache breakpoint (the marker for where the cached prefix ends). Everything before it then stays unchanged. Anthropic compared two placements of one 25-token status line on a 20-issue triage job, using Claude Sonnet 5 and the 5-minute cache, with three runs each. At the end of the newest user turn, a run averaged $0.59 USD, between $0.55 and $0.61 USD. At the front of the system prompt, it averaged $4.24 USD and got no cache reads. A later repeat with the same setup produced $0.61 USD and $4.28 USD.